# How to Point One Claude Desktop Machine at Claude for Government

These steps suit a pilot device or a small group of devices. Use Claude Desktop 3.1623.4 or later. On a device configured this way, the user can still sign in to claude.ai.

1. **Install and open the app.** The Windows installer registers a Windows system service, so run it as a local administrator. The claude.ai sign-in screen appears, which is normal for an unconfigured app. Remain there and do not sign in.
2. **Reveal the configuration window.** It stays hidden until developer mode is on. Choose **Help**, then **Troubleshooting**, then **Enable Developer Mode**, and confirm. On Windows, **Help** sits under the ☰ application menu on the sign-in screen. The app relaunches with a **Developer** menu.
3. **Open it.** Choose **Developer**, then **Configure Third-Party Inference**. The name is misleading, but this is the right option.
4. **Enter the address.** Click **Source** in the left sidebar, which is last and dimmed but clickable. Type `https://<claude-for-government-host>/gateway-api/user/bootstrap` into **Bootstrap config URL**. Change nothing else, and leave **Trust bootstrap-delivered settings** off. Claude for Government supplies the provider, credentials, and model list after sign-in.
5. **Restart and sign in.** Click **Apply Changes**, then **Save & Restart**. Pick **Sign in with your organization**, which now appears beside the claude.ai option. Sign in through the browser, match the pairing code, and approve.
6. **Check the account.** Back in the app, **Continue as** shows the email address that signed in. Verify that it is yours and click **Continue**.
7. **Allow the gateway.** The **Apply settings from your organization?** window lists a **Gateway base URL**, the address used for model inference. Expand it, and click **Allow** only if it is on your Claude for Government host. No organization settings apply before that click.